An empty string is what the standard text-extraction line for Claude Message Batch results produces when a succeeded message holds no text block. The line scans the message's content blocks, keeps those of type `"text"`, and takes the first match, without assuming the text sits at position zero. In the Anthropic Python SDK, with `msg` taken from `result.result.message`, it is a `next()` call over `msg.content`:

```python
msg = result.result.message
answer = next((b.text for b in msg.content if b.type == "text"), "")
print(f"[{result.custom_id}] {answer[:100]}")
```